**Q: Retiring an old agent in Claude Managed Agents, and I want to log the moment it happened. Which PHP call, and does it give me a time?**

Call `archive` with the agent's ID. It is part of the PHP SDK's `beta` namespace, and the object it returns includes `archivedAt`, a date-time recording when the agent was archived:

```php
$archived = $client->beta->agents->archive($agent->id);
echo "Archived at: {$archived->archivedAt->format(DateTimeInterface::ATOM)}\n";
```

The ID is the one that `$client->beta->agents->create()` returned when the agent was first made, and it is the only argument in this call. Since `archivedAt` is a date-time object, format it before writing it to your log; `DateTimeInterface::ATOM` works for that.